"If I paste this command, does it start charging us?" asks the on-call developer of a veterinary appointment bot that runs on Claude Haiku 5.5. She has an API key exported and a folder of saved requests whose format she has not checked.

`drop_block_probe.py`, the Python script that replays captured Claude API conversations to test preserved thinking (the check that earlier thinking blocks still match an unedited history), sends nothing unless it is given `--yes`. Invoked bare, it prints its plan and stops. The `--dry-run` flag validates the capture and prints the plan, also with no requests sent:

```text
python3 shared/preserved-thinking-migration/drop_block_probe.py captures/ --dry-run
```

After reading the plan, she adds `--yes` to send traffic. From that point every `/v1/messages` replay is billed, so the cost should be estimated and approved before the first run.